**Q: Lower effort always means a lower bill, right? I was about to drop my Sonnet agent from medium to low.**

Not always. The Claude Cookbook notebook "Cost Optimization on the Claude API" (August 9, 2026) made exactly that change on its insurance-claims agent, with prompt caching on, and got worse accuracy without a reliable saving.

At medium effort, the notebook's Sonnet model passed 10 of 10 claims in both trials, at $500 and $494 per 10,000 tasks. At low effort, the first trial passed 9/10 at $484, and the second passed 8/10 at $519, which is more than either medium trial cost. Those numbers come from one saved run of a nondeterministic agent loop, so measure pass rate and cost on your own eval before switching.